**Q: Claude Code plugin hooks: put them in the manifest or in their own file?**

Either works. The `hooks` field of `.claude-plugin/plugin.json` accepts a string path to a JSON file or an object holding the configuration inline. Its default is `"./hooks/hooks.json"`. A path to a different file looks like this:

```json
{
  "hooks": "./config/hooks.json"
}
```

The plugin-dev manifest reference ties the choice to complexity. It recommends inline configuration for simple plugins, meaning under 50 lines. Complex plugins should use an external JSON file. When a plugin has multiple hook sets, the reference advises separate files for the different contexts.